A Claude for Government user signed in from browsers on two different computers cannot identify which session belongs to which machine by device. No device name, browser detail, location or IP address is displayed. What the user can see is when each session began and whether it is for a browser or a Claude application. That is a limit of the **Sessions** tab in the web portal.